# Design note: signing in to an MCP connector through Microsoft Entra ID

**Context.** An organization runs the Claude for M365 Office add-ins on a third-party platform (Microsoft Foundry in this case) and wants users to reach its own MCP server with their Entra ID accounts. Any connector with a "Connect" button, whether it comes from `mcp_servers` or the Enterprise Admin Console, is signed in to by the add-in from the browser, using the OAuth 2.0 authorization-code grant with PKCE. That flow requires dynamic client registration, which Entra ID doesn't offer, so the MCP server can't name Entra ID as its authorization server.

**Design.** The organization runs its own authorization server that meets all the add-in's OAuth requirements. It may share the MCP server's origin or have a separate one. If the MCP server publishes protected-resource metadata, that metadata must name this server.

**Sign-in sequence.**

1. The add-in opens the authorization endpoint in the user's browser.
2. The endpoint redirects the user to Entra ID.
3. The organization's server sends the browser to `https://pivot.claude.ai/auth/gateway-callback`, the redirect URI that it must accept.
4. The organization's server issues the tokens.

**Parameter handling.** Whenever the add-in relies on protected-resource metadata, its authorization and token requests carry a `resource` parameter (RFC 8707) holding that metadata's `resource` value. The new server has to accept it.

**CORS per endpoint.**

| Endpoint | Requirement |
| - | - |
| Metadata, token | Return `Access-Control-Allow-Origin`. The browser sends no preflight. |
| Registration | Return `Access-Control-Allow-Origin`, answer the preflight, and allow `content-type`. On the MCP server's origin, also allow each name in the entry's `headers`. |